A run of thinking blocks, meaning several consecutive blocks of Claude's reasoning in one response, is resent to the Claude API as a whole. Editing a block, changing the order or dropping part of the run returns a 400 error. Leaving out the thinking of earlier turns is a separate case and is allowed outside a tool loop, with one exception: a block positioned between two blocks that are being kept can't be left out.